**Q: My understanding is that the commerce-builder research flow can drop its top pick into the cart during a research turn. Is that right?**

No, the starter evals pin the opposite. For the `purchase-research` shopping flow, the `/add-commerce-flow` command of the commerce-builder plugin (repository anthropics/commerce-agents) says a research turn writes nothing, checked with `never_calls` on the cart tools. It lists three other behaviors to pin for the flow. There is at most one intake turn. The criteria the agent gives follow a read of `search_policies`, the tool that this flow uses for buying guides, checked with `calls_tool`. The sources in a guide name retrieved material only.